# How to manage a service account and its workspaces with the Anthropic Go SDK

These steps use `client.Organization.ServiceAccounts` in the Anthropic Go SDK (anthropic-sdk-go). A service account is returned as `anthropic.ServiceAccount`, and its membership in a workspace as `anthropic.ServiceAccountWorkspaceMember`. In the snippets, `client` is an SDK client, `ctx` is a `context.Context`, and the params variables are values that you have filled in.

**1. Create the account.** `New` posts an `anthropic.OrganizationServiceAccountNewParams` to /v1/organizations/service_accounts.

```go
account, err := client.Organization.ServiceAccounts.New(ctx, newParams)
```

**2. Read or change it.** `Get` and `Update` both target /v1/organizations/service_accounts/{service_account_id}, with GET and POST respectively. `Update` takes `anthropic.OrganizationServiceAccountUpdateParams`. Like `New`, both give back `*anthropic.ServiceAccount`.

**3. Add it to a workspace.** Pass the service account ID and an `anthropic.OrganizationServiceAccountWorkspaceAddParams`. The request is POST /v1/organizations/service_accounts/{service_account_id}/workspaces, and the result is `*anthropic.ServiceAccountWorkspaceMember`.

```go
member, err := client.Organization.ServiceAccounts.Workspaces.Add(ctx, serviceAccountID, addParams)
```

**4. Check its workspaces.** `Workspaces.List` sends GET to that path with `anthropic.OrganizationServiceAccountWorkspaceListParams` and returns `*pagination.PageCursor[anthropic.ServiceAccountWorkspaceMember]`.

**5. Take it out of a workspace.** Here the string argument is the workspace ID, not the service account ID. The call takes `anthropic.OrganizationServiceAccountWorkspaceRemoveParams`, sends DELETE /v1/organizations/service_accounts/{service_account_id}/workspaces/{workspace_id}, and returns `*anthropic.OrganizationServiceAccountWorkspaceRemoveResponse`.

```go
removed, err := client.Organization.ServiceAccounts.Workspaces.Remove(ctx, workspaceID, removeParams)
```

**6. Archive it.** `Archive(ctx, serviceAccountID)` sends POST /v1/organizations/service_accounts/{service_account_id}/archive and returns `*anthropic.ServiceAccount`.

To see the organization's service accounts at any point, call `List` with `anthropic.OrganizationServiceAccountListParams`. It sends GET /v1/organizations/service_accounts and returns `*pagination.PageCursor[anthropic.ServiceAccount]`.